# How to list RBAC Roles with the Anthropic Terraform provider

These steps read RBAC (role-based access control) Roles using the `anthropic_rbac_roles` data source of the Anthropic Terraform provider, which is public beta software.

**1. Declare the provider.** Its only official source address is `anthropics/anthropic`, and `terraform init` installs it from the Terraform Registry.

```hcl
terraform {
  required_providers {
    anthropic = {
      source = "anthropics/anthropic"
    }
  }
}
```

**2. Add the data source.** The block accepts just one argument, the optional number `max_items`, which caps how many items are fetched. Leaving it out fetches all items, and a value of 0 has the same effect.

```hcl
data "anthropic_rbac_roles" "all" {}
```

**3. Read the results from `items`.** The roles arrive as a list in this read-only attribute. Each entry carries `id`, `display_name`, `source`, `created_at` and `updated_at`, all of them read-only as well.

```hcl
output "roles" {
  value = [
    for role in data.anthropic_rbac_roles.all.items : {
      id           = role.id
      display_name = role.display_name
    }
  ]
}
```

**4. Keep the `id` of any role you will refer to later.** The output above pairs each ID with its name so that you can recognize the role. For a built-in role, `display_name` holds Anthropic's name for the access that the role grants, and Anthropic may change it. The provider's documentation therefore advises storing a role's `id` when the reference has to last.